**How do I hand an MCP server's tools to Claude in Kotlin? One of my server's tools takes no arguments.**

The Kotlin MCP client tutorial, which uses MCP protocol version 2025-11-25 as supported by the latest stable Kotlin SDK, maps every tool from `mcp.listTools()` to an Anthropic SDK `ToolUnion`:

```kotlin
tools = mcp.listTools().tools.map { tool ->
    ToolUnion.ofTool(
        Tool.builder()
            .name(tool.name)
            .description(tool.description ?: "")
            .inputSchema(
                Tool.InputSchema.builder()
                    .type(JsonValue.from(tool.inputSchema.type))
                    .properties(tool.inputSchema.properties?.toJsonValue() ?: EmptyJsonObject.toJsonValue())
                    .putAdditionalProperty("required", JsonValue.from(tool.inputSchema.required))
                    .build(),
            )
            .build(),
    )
}

private fun JsonObject.toJsonValue(): JsonValue {
    val mapper = ObjectMapper()
    val node = mapper.readTree(this.toString())
    return JsonValue.fromJsonNode(node)
}
```

The input schema describes the tool's arguments. A tool whose `properties` is null gets an empty JSON object through the `?: EmptyJsonObject.toJsonValue()` fallback, and the `required` list is attached as an additional property. This client cannot connect to servers that accept only protocol version 2026-07-28.